**The macOS sandbox container for add-in data**

The per-app sandbox container is where the Claude Office add-in keeps its data on macOS, which means each Office app has its own history. For Excel, the claude-for-msft-365-install plugin's export-data guide gives this location:

```
~/Library/Containers/com.microsoft.Excel/Data/Library/WebKit/WebsiteData/Default
```

Every subfolder there represents one origin, the `scheme://host:port` of a site, and is named with a salted hash. Reading the plaintext `origin` file inside a subfolder reveals which origin it holds.